Malik, a freelance photographer, has just added a finance plugin to Claude. He hasn't signed in anywhere or linked his payment account, and he doesn't know which step comes first.

The Windsor.ai for Finance plugin includes a skill for this stage, named `finance-get-started`. Its described job is to set up Windsor.ai for Finance and get the user to a first answer. The steps it covers include signing in to the Windsor.ai finance MCP server and connecting Stripe, QuickBooks, PayPal, Xero, Chargebee or Braintree.

Malik takes payments through PayPal, so for him that means signing in and then connecting PayPal. The skill also covers reconnecting any of those six services, so `finance-get-started` applies again if he later has to link an account a second time.